**In theme-factory's Midnight Galaxy theme, Cosmic Blue is the dark base color, right? The name sounds like a night sky.**

No, the base is Deep Purple. In the Midnight Galaxy theme of the theme-factory skill, part of Anthropic's anthropics/skills repository, Deep Purple (`#2b1e3e`) is labeled the "Rich dark base." Cosmic Blue (`#4a4e8f`) has a different role: the theme file calls it the "Mystical mid-tone." The two entries appear in `skills/theme-factory/themes/midnight-galaxy.md` like this:

```markdown
- **Deep Purple**: `#2b1e3e` - Rich dark base
- **Cosmic Blue**: `#4a4e8f` - Mystical mid-tone
```

A deck that follows the theme would therefore take `#2b1e3e` as its dark foundation and use `#4a4e8f` for the middle tone.